The tres-report-advisor skill, which belongs to the TRES Finance plugin for Claude Code and recommends the right TRES report for a user's question, sets a default for historical balance requests. When a user asks for past balances and does not specifically need commit-based data, the skill tells Claude to recommend Asset Balances with Time Capsule (`HISTORICAL_BALANCE`). That report reconstructs balances for the date without a prior commit, while the alternative, Archives (`ARCHIVED_BALANCES`), relies on an existing commit snapshot.